# Questions and Answers: Oversight in Claude for Microsoft 365

Claude for Microsoft 365 is Anthropic's set of add-ins for Excel, PowerPoint, Word and Outlook. The answers below cover how users and admins keep track of what Claude does, as Anthropic described it when announcing the product.

**Does Claude for Outlook send email without the user?**
No. Nothing goes out until the user clicks send. Replies arrive as drafts in Outlook's compose pane, already carrying recipients, a subject and a body, and the user reviews each one. Claude for Outlook was announced as a public beta.

**Are calendar invites treated the same way?**
Yes. An invite checks attendee availability and opens in Outlook's native event form, and the user reviews it before it goes out.

**How can a security team see Claude's actions?**
Through OpenTelemetry, which Enterprise admins can configure. It streams prompts, tool calls and document references to the organization's own collector, meaning the destination that receives the data. Anthropic said this lets security teams see exactly what Claude does across every app.

**Is there a view of who uses which add-in?**
The Analytics API provides one. Activity is broken out along three lines: per user, per app and per day.

**How do these mechanisms differ?**
Review before sending belongs to the individual user in Outlook. The OpenTelemetry stream carries the prompts, tool calls and document references themselves, while the Analytics API reports activity by user, app and day.